An engineering manager, Denise, wants her team to practise building an incident assistant, but she has no time to write a believable outage for them. She also wants it clear that a person makes the final call.

The SRE / Incident Response Agent breakout in Anthropic's agent-sdk-workshop repository comes with a scenario already written. The checkout service is alerting on error rate. A deploy went out 20 minutes ago. A runbook, meaning a written response procedure, covers exactly this situation. The agent has to connect those three things and then tell the human on-call what to do, which fits the division of work that Denise wants: the agent investigates and advises the person holding the pager. Her team can start the scenario from the repository root with `./workshop breakout sre-agent`.